CLAUDE.md is a file of project instructions that Claude Code loads into context every session. Michael Carpenter, Director of Product at Twilio and builder of the Feature Factory development system, calls it "your most powerful tool" for exactly that reason. Because the file loads each time, he says, every instruction written in it applies everywhere, automatically.